**A hallway conversation about prompt caching in a visionOS app**

Mara and Teo were building a museum guide for the visionOS 27 beta with Claude for Foundation Models, the Swift package that lets Apple's `LanguageModelSession` drive Claude.

"I have a ticket to turn on prompt caching," Teo said. "Where is the switch?"

"Close the ticket," Mara said. "The package applies prompt caching by itself. We get it with no setup."

"Then I'll tune it. I want to set the cache TTL, meaning how long a cached entry lives, and put a breakpoint right after the exhibit descriptions, so that I decide where the cached part of the prompt ends."

"You can't do either one. TTL and breakpoint placement aren't configurable in this package."

Teo frowned. "But the integration runs on the Messages API of the Claude API. Why would those controls go missing?"

"Because our code reaches Claude through Apple's Foundation Models provider protocol. The package exposes the Messages API capabilities that the protocol can express and nothing further. Caching controls have no representation there, so the package has no place to accept them from us."

"Would another model change that?"

"The limit comes from the protocol, and the protocol is the same whichever Claude model we pass. The status is the same too: the integration is in beta on every model, and its APIs might change during the beta."

"And if we ever need to control caching ourselves?"

"Then that work needs direct access to the Messages API. This package isn't a general-purpose Messages API client. Anthropic's Client SDKs give that direct access, in other languages."